A revenue operations lead is writing an internal guide to the team's Claude setup and needs the exact names of the tools for repeated work and for sending results to colleagues.

Coefficient SuperAgent, a data agent in the Claude marketplace, lets users run their team's Playbooks for work they repeat. Its Playbook and task tools are:

```
coeff_list_playbooks
coeff_get_playbook
coeff_run_playbook
coeff_list_tasks
coeff_get_task
coeff_run_task
```

It also provides these tools:

```
coeff_find_send_targets
coeff_send
coeff_list_conversations
coeff_poll
coeff_respond
```

Playbooks and tasks each have a list, get and run tool. The guide should also note that SuperAgent can share an answer or chart in Slack or by email, and that Claude asks the user to confirm first.